**A 500 means nothing changed, doesn't it?**

*Years of REST work taught me that a server error equals a failed operation. Can I assume so when refreshing Linked billing tokens?*

That assumption is unsafe here. In Claude Platform OAuth (beta), a `5xx` from `auth.claude.com` can follow a refresh that took effect. Anthropic's Python sample therefore calls every `5xx` lost, with one exception, a refusal:

```python
def is_lost(response: httpx2.Response) -> bool:
    if response.status_code < 500:
        return False
    refused = (
        response.status_code == 503
        and error_body(response).get("type") == "error"
        and "retry-after" in response.headers
    )
    return not refused
```

`error_body()` returns the JSON body as a dictionary, or an empty one. A refusal needs all three marks together: status `503`, top-level `"type": "error"`, and a `retry-after` header. A `503` lacking either of the last two is treated like any other `5xx`.